Ask Claude is the way to put a question to Claude inside Claude Academy. On a Team or Enterprise plan, an owner must first turn on the Claude in Academy setting, and the user signs in with their account in that organization. The user then clicks "Ask Claude" (or presses ⌘K on Mac or Ctrl+K on Windows), types the question, and presses Enter. When responding, Claude may consider the page the user is on and their course progress.